**Briefing: Claude becomes generally available in Microsoft Foundry**

*What was announced.* Anthropic's changelog carried an entry titled "Claude in Microsoft Foundry is now generally available." It announced that Claude models had reached general availability in Microsoft Foundry, hosted on Azure. The entry was filed under the Engineering department and the API account type.

*How access is managed.* A customer works with Claude through the Azure controls that its teams already use. Anthropic names three of them:

- authentication
- billing
- governance

*Where requests are processed.* Inference is the step in which a model takes an input and produces its response. With Claude hosted on Azure in Microsoft Foundry, the customer can choose where that step is processed. One of the choices is a US data zone, which Anthropic describes as intended for teams with data residency requirements, meaning rules about where their data may be handled.

*Which models came first.* Two models made up the starting lineup on Azure: Claude Opus 4.8 and Claude Haiku 4.5. Both were offered in the Messages API with what Anthropic calls core capabilities, and the changelog gives prompt caching and extended thinking as examples. Anthropic introduced the pair with the words "to start," so the list describes what was on Azure at the time of the announcement.